Five kinds of billing work can be done through Claude on data held in Sequence: looking up customers, tracking invoices, inspecting billing setup, reviewing credit notes, and reporting on revenue. These five tasks are the key features that the Claude marketplace gives for the Sequence connector, the integration that lets Claude work with a user's Sequence billing, invoicing and revenue data.